Mid-conversation system messages (`role: "system"` entries added to the message list) can carry a harness's reminders to Claude without touching earlier turns. They are append-only, as is a `text` block placed after the last `tool_result`, so neither one affects the preserved-thinking check that keeps replayed thinking valid while the history before it is unchanged. Frequency is the thing to watch on Claude Sonnet 5.5: that model can ignore the developer's own instructions and reminders if they come after every tool result, so do not send one after each.